**`CLAUDE_CODE_ENABLE_FUNCTION_HOOKS`**

`CLAUDE_CODE_ENABLE_FUNCTION_HOOKS` is an environment variable from the early access period of Claude Code mods, the plugins that run code inside Claude Code. Claude Code v2.1.287 and later ignores it whatever its value, so a `0` leaves mods on in those versions. Administrators who set it to `0` during early access should replace it with the built-in guard's `allowManagedModsOnly` option in managed settings.